Each additional MCP server that agents reach with server-obtained OAuth tokens means another pass through operator setup in self-hosted Claude Managed Agents. The work begins with others: the MCP server and authorization server owners prepare to accept grants. The operator then verifies that the procedure fits, edits the settings file to allow hosts and list the authorization server, reviews every host entry, and restarts the servers. That sequence is the server-side setup for workload authorization grants, in beta.